A user revising a draft from Claude does not need to explain which paragraph is meant, and does not need to move to another app. Highlighting the passage in the draft, which is open next to the conversation, already shows Claude where the change goes. The capability that makes this possible is in-place draft editing, listed in Anthropic's changelog under Claude's Artifacts feature.